Searching a custodian's account-owner records by name can return people who do not own the account at all. An agent acting under a power of attorney may be listed there, and so may a view-only contact, because such records can include those with authority over an account alongside its owners. The warning is written into `account-only-systems.md`, the rule file that Anthropic's Claude for Financial Advisors plugin uses for systems with no household object.